**Q: On Bedrock, where does my agent's tool execution physically happen, and whose setup guide should I follow?**

With Claude Managed Agents through Amazon Bedrock (beta), the agent's built-in tools run in one of two places: your own AWS account or your own machine. AWS operates the service on Bedrock, so AWS's documentation is what you follow to set that up.

Don't assume this describes Claude Platform on AWS, which is a separate platform. Anthropic operates Claude Managed Agents there, and you choose between a cloud environment, where Anthropic runs the sandbox, and a self-hosted sandbox, where a worker program on your infrastructure carries out the bash and file tool calls.